Someone who built up chats and projects on a Free, Pro, Max, or Ultra Claude plan, using their work email, may want that history inside the company's workspace. If the company is on a Team plan, the way to get it there is for the person to start the move themselves, which is called voluntary migration. On an Enterprise plan, voluntary migration also works, and an admin can alternatively claim accounts on the company's domain. Either way the emails must match, and some content is left behind.